Eleven tools appear in the listing for one Claude marketplace plugin that works with the Harness Platform: `harness_create`, `harness_delete`, `harness_describe`, `harness_diagnose`, `harness_execute`, `harness_get`, `harness_list`, `harness_schema`, `harness_search`, `harness_status` and `harness_update`. They share a common `harness_` prefix, which matches the name of the plugin that supplies them to Claude. That plugin is Harness, found at claude.com/marketplace/plugins/harness.